**Boundaries of a change: four cases from the Claude Platform**

A platform change seldom covers every request, organization and date at once. Four changes from December 2026 each drew their boundary in a different place.

*A boundary in time.* From December 18, 2026, some Claude Science plugin use in Claude Enterprise organizations counted under the `science` product, where it had counted under `chat`, `cowork`, or `chat_cowork_unified`. The Usage and Cost Analytics API and the usage and cost reports of the Claude Enterprise Analytics API were both affected. Earlier usage didn't move. A product filter that lists any of the three older values should gain `science`, a value that covers the Claude Science app too.

*A boundary that moves.* The same day brought a change for organization-owned plugins: a Git-synced update can wait for its content scan while members keep the version they have. The change was to reach organizations gradually. Plugins API code that treats the newest version as the served version needs an update.

*A boundary per request.* Images from MCP tools launched in beta for the MCP connector on December 18, 2026. With the `mcp-client-2026-11-21` beta header, Claude receives the images that a tool returns, and they appear in the response's `mcp_tool_result` block.

*A boundary by organization and credential.* On December 21, 2026, the Admin API gained an endpoint that reports which members took which Claude Academy courses and who completed them. It serves Claude Enterprise organizations, takes an Enterprise Admin API key with the `read:academy` scope, and isn't available where HIPAA readiness is enabled.